A `latest` reference to a Skill resolves to its newest Skill Version, and the public beta Anthropic Terraform provider can show which version that is. The `anthropic_beta_skills` data source reports the version's ID for each listed skill under `latest_version_id`. No Skill exists without at least one version, so this value is never missing from an item.

```hcl
data "anthropic_beta_skills" "listing" {}

output "newest_version_by_skill" {
  value = { for s in data.anthropic_beta_skills.listing.items : s.id => s.latest_version_id }
}
```